**Writing a test plan for a tunneled MCP server: one check or two?**

*I'm drafting acceptance steps for our Claude Enterprise MCP tunnel and want each line to prove one thing.*

Two lines will cover it, because sign-in and tools are verified separately.

1. **OAuth sign-in.** From your own connector settings in claude.ai, connect the connector, sign in and approve access. Do this on a device that can reach the authorization endpoint. The passing result is the connector showing as connected.
2. **The server's tools.** Test the tunnel with a tool call.

The first line checks the OAuth sign-in, and the second is the check for the MCP server's tools. If line 1 fails, find the symptom in the sign-in troubleshooting entries.